A product manager has a working React prototype spread over many files and wants one file that a colleague can open as an artifact in a Claude conversation. Anthropic's web-artifacts-builder skill handles this with its bundling script:

```bash
bash scripts/bundle-artifact.sh
```

The output is `bundle.html`, a self-contained artifact in which all JavaScript, CSS and dependencies are inlined. With nothing left outside the file, it can be shared directly in Claude conversations as an artifact. There is one requirement to check first: the project must have an `index.html` in its root directory. If she moved that file into a subfolder while reorganizing, it has to be back at the root before she runs `bundle-artifact.sh`. After bundling, the web-artifacts-builder workflow continues by sharing the HTML file with the user.